**I assume Doctolib brought in Claude Code mainly to offload the routine chores from its developers. Have I got that right?**

Yes, that was the starting point. According to Anthropic's case study, Doctolib first adopted Claude Code to take repeatable work off its engineers. Documentation, tests, pull request reviews and technical debt kept drawing developers away from the problems that matter most on a healthcare platform. Jean-Claude Kuo, Staff Product Manager at Doctolib, put it this way: "Engineers were spending valuable time on repeatable tasks instead of solving complex healthcare challenges." The case study reports that this first rollout worked, and that the bottleneck then moved to the work surrounding the code, such as review.